**Briefing: Affinity and Claude in Four Questions**

*What is being offered?*
Affinity has a listing on the Claude marketplace. Its pitch reads: "Spend more time on your craft by automating repetitive tasks with Claude and Affinity." Underneath it is the Affinity MCP server, which is what joins Claude to the Affinity by Canva desktop app.

*What benefit does the listing claim?*
The claim is saved time. According to the listing, the server delivers this either by automating repetitive tasks or by creating entirely new Affinity tools and workflows, and these can be saved and then reused when needed.

*How many tools does the server provide, and what are they called?*
There are eleven, listed in this order:

1. `execute_script`
2. `render_spread`
3. `render_selection`
4. `list_sdk_documentation`
5. `read_sdk_documentation_topic`
6. `search_sdk_hints`
7. `list_library_scripts`
8. `read_library_script`
9. `save_script_to_library`
10. `add_sdk_hint`
11. `report_sdk_issue`

*Which of them concern the SDK?*
Five of the eleven relate to the SDK, or software development kit, and each has `sdk` in its name. In the numbered list they are items 4, 5, 6, 10 and 11: `list_sdk_documentation`, `read_sdk_documentation_topic`, `search_sdk_hints`, `add_sdk_hint` and `report_sdk_issue`. The other six tools of the Affinity MCP server have names that refer to scripts or to rendering.